# Troubleshooting: a Claude Agent SDK session ID does not resume

**Symptom.** You passed a saved session ID to the `resume` option of `query()` (Python or TypeScript) and did not get your earlier conversation back. The checks below establish whether the session's transcript file can be found.

**Check 1: Is this the machine that ran the session?** Resuming by ID needs the session file to exist on the current machine. If the process now runs on another host or in a serverless environment, mirror transcripts to shared storage with a `SessionStore` adapter.

**Check 2: Did the working directory change?** Claude Code searches beyond the current project directory for the ID, so you can resume from anywhere on the machine. Before Claude Code v2.1.223 the lookup covered only the current project directory and its git worktrees. An SDK version that bundles an older CLI still has that narrower scope.

**Check 3: Are you looking in the right root?** Sessions are stored at `~/.claude/projects/<encoded-cwd>/*.jsonl`. When the `CLAUDE_CONFIG_DIR` environment variable is set, the root is `$CLAUDE_CONFIG_DIR/projects/`.

**Check 4: Do you have the right folder name?** Take the absolute working directory and swap each non-alphanumeric character for `-`. The path `/Users/me/proj` gives `-Users-me-proj`. A converted name longer than 200 characters is truncated and gets a hash appended, so compare only the first 200 characters when you list `projects/`.

**Check 5: Was the folder name overridden?** If `CLAUDE_CODE_PROJECT_DIR_NAME` is set beside `CLAUDE_CONFIG_DIR`, the files sit under that name in `projects/` and not under the encoded path. This variable requires TypeScript Agent SDK v0.3.234 or later, or Python Agent SDK v0.2.140 or later.